**Clear confirmation with a hidden comment**

The confirmation that the Security posture page in claude.ai shows before clearing an attestation generally does not mention the comment when the organization cannot see it. Clearing still deletes that comment, irreversibly. One exception exists: for an Accepted risk or Failed attestation on an automatic control, noted as not in effect because the control's check passes, the confirmation says that any saved comment will be deleted (it says "reason" for an accepted risk). The Activity Feed records the clear without indicating that a comment was deleted.